The diagnostic report from Claude Desktop on third-party (3P) is a `.zip` file holding the configuration state, application logs, and environment details needed to investigate a problem. Conversations aren't included. Log lines can still quote text from a file, a message, or a tool's output, and they can name items such as files, folders, chats, and tasks. The app masks details that match known patterns, such as email addresses and common access token formats, and its masking is limited to those patterns. Review the files in the `.zip` file before you send it.